**Q: Does voice mode work in Claude Cowork? What about chats where Claude is busy with a task?**

Cowork doesn't have it. Claude Cowork offers dictation, which converts your speech into text so you can enter prompts by speaking, but voice mode, the two-way conversation in which Claude replies aloud, isn't available there.

The answer to your second question is yes in the new Claude experience. Voice mode works in any conversation there, and that includes conversations where Claude is working on a task. So in Cowork you can speak your prompts through dictation, while a spoken back-and-forth during a task is possible in the new Claude experience.